**Symbolic links as Cowork project folders**

A symbolic link can stop a Cowork project folder from being mounted, that is, made available to a session. This happens when the folder is reached through a link that sits inside another of the project's folders, or inside a folder that a Cowork task on your task list uses, and the link leads outside that folder. The session starts without the folder and the app tells you. To fix it, replace the entry in the project with the actual folder you want.